Mei, a trainee in a valuation team, clicks on one cell of a grid that sets discount rates against long-run growth and asks what it is calculating. Anthropic's dcf-model skill, in the anthropics/financial-services repository, describes the formula Claude should write there. The cell takes WACC (weighted average cost of capital) from its row header and terminal growth from its column header. For cell B88 in the skill's example, `$A88` holds 8.0% and `B$87` holds 2.0%. The example structure is:

```
=([SUM of PV FCFs using $A88 as discount rate] + [Terminal Value using B$87 as growth rate and $A88 as WACC] - [Net Debt]) / [Shares]
```

It sums the present values (PV) of free cash flows (FCFs) at that WACC, adds terminal value at that growth and WACC, subtracts net debt and divides by shares. The recommended approach is to reference the main discounted cash flow calculation and substitute these two values.